Accepting a Claude artifact invite that arrived at an email address not tied to a Claude account takes one step: the invitee opens the invite while signed in to their existing Claude account. This method, introduced for Claude's Artifacts feature on December 10, 2026, works when the person who owns the artifact has a Pro, Max, or Ultra plan. Company domain restrictions continue to apply.